**Decision guide: does Pyvar Portfolio Analytics fit the job?**

Four questions help an analyst judge whether the Pyvar Portfolio Analytics plugin from the Claude marketplace matches a piece of portfolio work.

**1. Is the job optimisation or performance measurement?** For optimisation, the plugin's functions include the Markowitz, Black-Litterman and risk-parity approaches. For measurement, they include Sharpe, Sortino and drawdown. An analyst who wants to set a risk-parity allocation beside a Markowitz one will find both methods named among the functions.

**2. Does the job call for attribution, factor models or related analysis?** Brinson attribution is covered, and so are Fama-French factor models, abbreviated FF5. The plugin also names PCA, HMM and ESG, abbreviations that commonly mean principal component analysis, hidden Markov model, and environmental, social and governance.

**3. Does a live API suit the workflow?** The plugin consists of one skill, `pyvar-portfolio-analytics`. That skill runs pyvar's portfolio-analytics functions, 50 in all, on the live pyvar.com API.

**4. Is the developer's identity a consideration?** The plugin holds the "Verified" developer tier. In the Claude marketplace, this tier marks plugins whose developers have had their identity verified by Anthropic.

If the required method appears under the first or second question and running it on the pyvar.com API is acceptable, the plugin is a candidate for the work.